**Q: I'm new to this, so bear with me. Say my JSON text stops halfway through a word, ending in `nul`. How does the partial JSON parser inside the Anthropic SDK for TypeScript handle that?**

It drops the fragment. The parser vendored in `src/_vendor/partial-json-parser` of `@anthropic-ai/sdk` treats `nul` at the end of the text as a literal that was cut off. Its `parser.ts` recognizes such a case with `LITERALS` and `isTruncatedLiteral`, and then discards the partial literal. The condition matters: the literal has to be cut off by the end of the text. Any other unknown word outside a string is rejected, because it makes the text something other than truncated JSON, which the parser does not repair.